A CLAUDE.md file for a Claude Agent SDK agent should hold four kinds of content, according to the Claude Cookbook tutorial "The chief of staff agent" (September 12, 2025): high-level context and strategy, company information and standards, pointers to where detailed data lives, and guidelines on when to use high-level versus detailed numbers. The Python tutorial likens this memory file to an "onboarding document" that orients the agent, while detailed files are "source systems" to query when precision matters.